**Making files available to every chat in a Claude project**

For a report, a spreadsheet export or a set of notes to inform all conversations in a Claude project, it has to live at the project level. PDFs, documents, CSVs and text files can be uploaded there, and Google Drive can be connected as well. Each chat in that project then draws on the material as context. The place that stores this shared content is the project's knowledge base.